**What does `[NO_INSTALL_RESULT]` mean? Claude Desktop, SSH host.**

It means that the install step on the host printed no result. The code shows under **View details** when SSH has connected but setup of the SSH remote session fails on the host, where Claude Desktop places and starts the remote server and the engine.

One cause is a home directory on the host that is mounted `noexec`, so look at how the SSH user's home directory is mounted. The same mount option is also among the causes of two other install errors, `[SERVER_NOT_RUNNABLE]` and `[SETUP_DIR_NOEXEC]`.